The Activity Feed of the Compliance API contains Security posture changes only from the point at which it began recording these activities for the organization. Until someone makes or changes an attestation (a person's recorded statement about a security control), a request filtered to these activities returns an empty `data` array, and that response is valid. To test the setup, verify that the organization has these activities, ask someone to attest to a control, let some time pass and send the request again.